# Two Kinds of Missing Command on Zoom Video SDK for Web, Compared

A missing message on the command channel, the Zoom Video SDK feature for sending custom data among participants of one session, can have more than one origin. The Web command channel guide in the Zoom plugin for Claude (part of Anthropic's `knowledge-work-plugins` GitHub repository) separates a setup mistake in the Web client from a failure between SDK platforms, and gives each its own fix.

| | Commands not received | Cross-SDK messages not arriving |
|---|---|---|
| Stated cause | `getCommandClient()` not called after join, or listeners registered before join | Version mismatch or timing issues between different SDK platforms |
| Stated fix | Correct the setup order | Add a server-side polling fallback |

The first failure is repaired by reordering calls. Code such as the following attaches its listener too early and will not receive messages:

```javascript
client.on('command-channel-message', handler);  // WILL NOT RECEIVE MESSAGES
await client.join(topic, jwt, userName);
```

The sequence that the guide prescribes puts `client.join()` at the start, follows it with `client.getCommandClient()`, and leaves listener registration for last.

For the second failure, the guide's fix has the client check a server on a timer:

```javascript
const pollTimer = setInterval(async () => {
    const res = await fetch(`/api/status/${sessionName}`);
    const data = await res.json();
    if (data.ready) {
        clearInterval(pollTimer);
        handleData(data);
    }
}, 3000);
```

In this example the interval is 3000 ms and `/api/status/${sessionName}` is a sample server endpoint. A JSON response with `data.ready` set triggers two actions: `clearInterval(pollTimer)` stops further requests, and the data goes to `handleData(data)`.